The default housing intake in the `/legal-clinic:client-intake` skill, from Anthropic's legal-clinic plugin for law school clinics, applies when the clinic has provided no housing template. It asks about the type of housing (private, subsidized or public) and what happened (a notice received, a lockout, a conditions problem or a deposit dispute). It then covers lease terms and payment history, followed by habitability issues: repairs requested, the landlord's response and documentation. Its final item is timeline urgency, namely the notice date and any court date.